Two hours into a refactor with Claude Code, Mei has a working plan built around a job queue. She wonders whether streaming would be simpler, but she doesn't want the experiment to muddy a conversation that took so long to get right. Her usual workaround is pasting the highlights into a fresh terminal.

Branching a session does this properly. Claude Code duplicates the conversation up to the present moment and moves Mei into the duplicate, while the original stays as it was. She can explore streaming there and still have the queue-based path waiting. From inside the session she runs:

```text
/branch try-streaming-approach
```

Branching suits trying an alternative next to the existing path. If Mei only wanted to rewind to an earlier point within the same single session, the Claude Code feature for that is checkpointing.